# Questions and answers on `ant` CLI releases from May to July 2026

**When did Anthropic's `ant` CLI gain Workload Identity Federation?**
It was added in version 1.5.0 on 2026-05-04. Interactive OAuth and auth profiles were part of the same release.

**Did 1.5.0 also cover choosing a workspace during federation?**
That came the next day. Version 1.6.0 (2026-05-05) allowed targeting a workspace for the OIDC federation token exchange, where OIDC stands for OpenID Connect.

**Can path and query parameters be supplied through a pipe?**
Yes. Support for passing path and query parameters over stdin (standard input) was the other addition in 1.5.0.

**Which release brought cache diagnostics?**
Version 1.8.0 (2026-05-13) added API support while the feature was in beta. Version 1.36.0 (2026-09-28) later recorded cache diagnostics as generally available, with `diagnostics` on `Message` and `MessageCreateParams`.

**When could the CLI work with self-hosted sandboxes?**
Version 1.9.0, dated 2026-05-19, added client support for self-hosted sandboxes in Managed Agents (CMA) and included sandbox helpers.

**What was added for MCP Tunnels, and when?**
API support for MCP Tunnels was added in version 1.18.0 on 2026-07-16. MCP is the Model Context Protocol.

**How do these releases line up for a copy at 1.8.0?**
Version 1.8.0 followed federation, OAuth, auth profiles, stdin parameters and workspace targeting, and it introduced the cache diagnostics beta. Self-hosted sandboxes (1.9.0) and MCP Tunnels (1.18.0) came afterward.